**Research and structure versus licensed legal judgment**

Research, organization and structure are things a tool can do well, whereas licensed legal judgment about one person's specific situation is something a tool can't supply. On that view, paying for a few hours of a lawyer's time at the right moment usually costs less than the mistake it prevents. This is the reasoning given to non-lawyers in the cold-start-interview skill, the setup interview of the corporate-legal plugin in Anthropic's anthropics/claude-for-legal repository, which says its different handling of those users is not a disclaimer.